**`.claude/worktrees/` in `.gitignore`**

`.claude/worktrees/` is the directory at the repository root where Claude Code creates git worktrees by default. Each worktree is a separate working directory holding its own copy of the project's files. Listing the directory in `.gitignore` stops the contents of those worktrees from showing up as untracked files in your main checkout.

```
.claude/worktrees/
```